Before charting token usage and cost over time for a Claude Enterprise organization, find out how its plan is structured. The per-user and organization-level reports apply to usage-based Enterprise plans, while a seat-based plan sees only usage credits reflected in them. No such check is needed for engagement and adoption data, since every Enterprise plan has it. These rules describe the cost and usage endpoints and the engagement data of the Claude Enterprise Analytics API.